**Resumable Messages in the Claude API**

Resumable Messages is a beta feature of the Claude API that lets a single assistant turn span several requests. A long response can pause partway through, and the API can hand back a resumption token, a value that the application sends in a later request so the turn can finish. Claude then continues the work it had begun instead of starting again. If a 20,000-word guide reaches its length limit in the middle of a sentence, Resumable Messages gets the rest of that same guide.